A higher effort level and a larger Claude model are paid latency levers on the Claude API. Effort sets how many tokens the model spends and usually changes the number of calls in an agent loop, and a more capable model sometimes finishes in fewer turns, so either move upward is worth testing. Neither is free. The amount that each adds per task must be counted against the application's cost limit when deciding whether to adopt it.